Someone on the team behind a public library's reading-recommendation service leaves a question in the shared setup notes: "Who should our identity tokens say they are meant for? Does that change per service?" The service gets its identity from SPIRE and needs to call the Claude API.

For Workload Identity Federation (WIF) with SPIFFE, the answer is fixed. A workload fetching a JWT-SVID, the signed JSON Web Token that carries its SPIFFE identity, always requests the audience `https://api.anthropic.com`. That string lands in the token's `aud` claim.

The team writes the value a second time on the Anthropic side. The federation rule they create in the Claude Console has an `audience` matcher, and it takes the identical `https://api.anthropic.com`. A second library service added later requests the same audience, because what tells workloads apart is the SPIFFE ID in `sub`.